**I want our automation account to have the billing role in a workspace. Can I just pass `workspace_billing` when I add it?**

That role isn't available: service accounts cannot hold `workspace_billing`. In the Claude API's beta method Add Workspace To Service Account (`POST /v1/organizations/service_accounts/{service_account_id}/workspaces`), the `workspace_role` body parameter has the type `BetaNoBillingWorkspaceRole`, which allows four values:

- `workspace_admin`
- `workspace_developer`
- `workspace_restricted_developer`
- `workspace_user`

You may notice `workspace_billing` in the response schema, where `workspace_role` uses the broader `BetaWorkspaceRole` type with five values. Its presence there doesn't lift the restriction, so choose one of the four roles above for your request.